**Why `Create*` and `Delete*` miss external keys on Claude Platform on AWS**

*My policy denies `aws-external-anthropic:Create*` and `Delete*`. That stops people adding or deleting external keys too, doesn't it?*

Those wildcards don't match the key actions. On Claude Platform on AWS, adding an external key uses the `Register` verb and the `DELETE` route uses the `Disable` verb:

| Route | IAM action |
| --- | --- |
| `POST /v1/organizations/external_keys` | `RegisterKey` |
| `GET /v1/organizations/external_keys` | `ListKeys` |
| `GET /v1/organizations/external_keys/{id}` | `GetKey` |
| `POST /v1/organizations/external_keys/{id}` | `UpdateKey` |
| `DELETE /v1/organizations/external_keys/{id}` | `DisableKey` |

To block those two writes, deny `RegisterKey` and `DisableKey` by name, and add `UpdateKey` to block changes. All five actions are CloudTrail Management events, the class for control-plane operations.